A bug report lands on the developer of a music-licensing agent: the code that detects silence never finds any text in Claude's `thinking` blocks, so its tally of quiet steps looks off. The request sets the thinking `display` to `"omitted"`.

That setting is the cause. On the Claude API, `"omitted"` leaves every thinking block empty, so a silent-step count that relies on thinking text comes out wrong. The setting that fits is `"updates"`, a beta enabled by `thinking-display-updates-2026-08-18` on supported models such as `claude-opus-5-6`. Under it, any `thinking` block with text is a progress update that can go straight to the user.

In Python, pass `thinking={"type": "adaptive", "display": "updates"}` to `client.beta.messages.create`, then check the blocks:

```python
for block in response.content:
    if block.type == "thinking" and block.thinking:
        print(f"[update] {block.thinking}")
```